**Sending a message to Claude with AWS credentials through Amazon Bedrock**

With an AWS access key, secret key, session token and region in environment variables, curl can send a Claude Messages API request through Amazon Bedrock. These options supply the signature, the credentials and the headers:

```bash
--aws-sigv4 "aws:amz:$AWS_REGION:bedrock-mantle"
--user "$AWS_ACCESS_KEY_ID:$AWS_SECRET_ACCESS_KEY"
-H "x-amz-security-token: $AWS_SESSION_TOKEN"
-H 'Content-Type: application/json'
-H 'anthropic-version: 2026-10-21'
```

The region appears twice, once in the signing string and once in the host name. Post the JSON body to the path `/anthropic/v1/messages` on the `bedrock-mantle` host, which gives the full URL `https://bedrock-mantle.$AWS_REGION.api.aws/anthropic/v1/messages`.